**List Review Cases (Claude API, beta)**

List Review Cases is a beta endpoint of the Claude API, called as `GET /v1/compliance/review/cases`. It returns compliance review cases, which Anthropic sends about flagged messages, for every organization that the API key can reach. Without sort parameters, the newest cases come first. An Admin API key that carries the `read:compliance_review_cases` scope is allowed to call it.

```bash
curl https://api.anthropic.com/v1/compliance/review/cases \
    -H 'anthropic-version: 2026-10-21' \
    -H "Authorization: Bearer $ANTHROPIC_API_KEY"
```